**Canonical Cost & Usage product names in connector analytics**

Five canonical Cost & Usage names label the Claude surfaces in connector usage data: `office_agent` for Office Agent, `cowork` for Cowork, `claude_code` for Claude Code, `chat` for chat, and `chat_cowork_unified` for Chat and Cowork unified. A Claude Enterprise organization sees them in the `product` field of Get Connector Usage (`GET /v1/organizations/analytics/connectors`, beta) after grouping by `product`. As a `filter[]` value, `chat_cowork_unified` is accepted only where Chat and Cowork unified is available. Requests require a key scoped to `read:analytics`.